The `metadata.user_id` value on a Claude API request is free text, and it is the most that distinguishes end customers when a platform has no user profiles (the per-customer records that let Anthropic separate traffic). In that setup, every end customer's requests come in under the platform's organization. Anthropic's automated safety classifiers run over API traffic, so a single end customer can set off an enforcement action that covers the entire organization.